Pre-warming the prompt cache on the Claude API prepares the cache ahead of the first real request after a quiet spell, so that the request can read a cached prefix. As a latency measure it is worthwhile only where that first request is visible to a user. Where nobody sees the wait on that request, skip pre-warming.